Each time Ines, a curriculum designer, starts a new conversation with an AI tool, she finds herself explaining her courses, her files and her preference for British spelling all over again.

Anthropic's Claude product overview groups three features under the heading "Don't start over." Memory lets Claude remember context from past conversations. Projects keep context, instructions and files organized by project, so each of Ines's courses can have its own. Instructions for Claude are preferences that apply across every conversation, which is where a standing spelling preference belongs.

The overview adds that Claude repeats a saved skill the user's way. Skills are things a user teaches Claude and records, so Ines could save her method for building a lesson outline and have Claude follow it again.